**Sandbox auto-allow mode and removals inside inline scripts**

The sandbox's auto-allow mode in Claude Code can approve, with no prompt, some critical-path removals that Claude Code recognizes inside inline scripts. A critical-path removal is an `rm` or `rmdir` aimed at a protected directory such as your home directory, and an inline script is one passed to `sh`, `bash`, `zsh`, or a similar POSIX shell with `-c`, as in `bash -c 'rm -rf ~'`. This exception applies outside plan mode. From Claude Code v2.1.345, it also applies only outside auto mode.